**The session ends while a tool is still running (Managed Agents, Python)**

A user may be looking at an approval prompt, or a custom tool may be halfway through, when a Claude Managed Agents session goes away. The reference loop (beta; Python 3.11+, `anthropic` 2.19.0+) forgets all pending calls at that point, and the task update right after cancels the matching asyncio tasks. A finished turn has the same effect:

```python
case "session.status_idle":
    done = event.stop_reason.type != "requires_action"
    if done:
        calls.clear()
```

For the session as a whole, the triggering events are `session.status_terminated` and `session.deleted`.